**We can't change models this sprint, and adaptive thinking is rejected**

*Our service is pinned to one Claude model for now. Asking for adaptive thinking gets a 400 from the Claude API. Do we have to go without thinking until the upgrade?*

No. The message tells you that the model has only extended thinking:

```text
adaptive thinking is not supported on this model
```

Extended thinking is still usable on that model, so send it until you switch. Treat it as a stopgap, because extended thinking is deprecated, and the lasting fix is a move to a model that has adaptive thinking.

When you pick the replacement, read `capabilities.thinking.types` from the Models API to see which values it accepts. Remove any `budget_tokens` field at the same time, since adaptive thinking uses effort and takes no budget.